Before each tournament weekend, an esports statistics company copies its Claude rate limits into a spreadsheet by hand. It is choosing between two clouds and wants its infrastructure code to read those limits directly.

With the Anthropic Terraform provider, that favors Claude Models on Google Cloud (Anthropic managed). There, the `anthropic_rate_limits` and `anthropic_workspace_rate_limits` data sources are usable, and so is the `anthropic_beta_deployment` resource, which calls a beta API and manages a Claude Managed Agents deployment. These three types are not among those listed for Claude Platform on AWS.

Choosing Google Cloud gives up nothing from the AWS list. Every type supported on Claude Platform on AWS, such as `anthropic_workspace`, `anthropic_beta_agent`, `anthropic_beta_vault`, `anthropic_skill`, `anthropic_compliance_settings` and the `anthropic_models` data source, is also supported on Claude Models on Google Cloud (Anthropic managed).